An open-source maintainer publishes a template in which Claude operates desktop apps for accessibility walkthroughs. Users deploy it on whatever cloud they have, and she is tired of bug reports caused by a default model that some platform doesn't carry. She also wants a default that is out of beta.

The template is built on the computer use tool, which supplies screenshots and mouse and keyboard control. Six models have it with available, non-beta status on every listed platform:

- Claude Opus 5.5
- Claude Opus 5
- Claude Opus 4.8
- Claude Sonnet 5.5
- Claude Sonnet 5
- Claude Haiku 5.5

Those platforms are the Claude API, Claude Models on Google Cloud (Anthropic managed and Google managed), Microsoft Foundry (hosted on Anthropic and hosted on Azure), Amazon Bedrock, Amazon Bedrock (bedrock-runtime) and Claude Platform on AWS. Any of the six satisfies both of her conditions.